**Q: Can one organization both handle PHI and have Enterprise Frontier Safeguards?**

No. An organization that processes protected health information (PHI) isn't given Enterprise Frontier Safeguards (EFS). The restriction also works in the other direction: confirming that an organization doesn't process PHI rules out HIPAA readiness for it, and that confirmation is among the choices that are hard or impossible to reverse.

What happens next depends on the Verification Portal (portal.anthropic.com). If it creates or links another organization for customer use, carry out the rest of the Claude Platform setup in that organization. If your organization processes PHI and the portal presents no alternative, go no further and ask your Anthropic account team.